The `build-zoom-meeting-sdk-app` skill, part of the partner-built Zoom plugin in anthropics/knowledge-work-plugins, describes itself as background reference for embedded Zoom meetings. Its scope spans web, mobile, desktop and Linux bot environments. It is not meant as the first stop: its instructions say to prefer the `build-zoom-meeting-app` or `build-zoom-bot` skill first and then route to `build-zoom-meeting-sdk-app` for platform detail.